**Q: I run a small HVAC shop, and half my job info is voice memos from the truck and photos on my phone. Does Anthropic's proposal-builder skill expect a proper written brief?**

It doesn't. The proposal-builder skill is part of Anthropic's Small Business plugin, kept in the anthropics/knowledge-work-plugins repository on GitHub. Its discovery extraction reference, which covers pulling job details out of what an owner has gathered before quoting, starts from the view that discovery arrives in whatever form the owner could capture between jobs. Call transcripts, voice memos, photos, drawings and RFPs (requests for proposal) all count. In the reference's words, "Every one of these is a normal input, not a degraded one." Your memos and phone photos are the kind of material it was written for.